AI Fluency for Scientists (beta) on Claude Academy sets three abilities as its learning goals. The first is getting help with the analysis of sensitive data without sharing that data. The second is asking for answers that can be checked, with the code, the assumptions and the sources shown. The third is handing off a whole workflow and then testing whether the result can be trusted.